Before lunch, Yusuf started `/loop 10m check the migration` in Claude Code and then closed his terminal window. When he came back, no checks had run.

`/loop` creates a session-scoped scheduled task, a repeating prompt that belongs to one session. Such tasks fire only while Claude Code is running and idle. Closing the terminal or letting the session exit stops them from firing, which is what happened to his migration check.

What Yusuf needs is to background the session rather than close it. Backgrounding carries `/loop` tasks over to a background session, which keeps running without a terminal. His machine must stay on, since `/loop` runs locally. For work that shouldn't depend on any session, Claude Code also offers cloud scheduled tasks, Desktop scheduled tasks and GitHub Actions.